Hannah is a product manager whose week has two kinds of work in it. She needs to analyze survey results and write a launch brief with marketing, and her developer, Sam, needs to build the feature in the codebase. Their company has a Claude Team plan, and she isn't sure which tool each of them should open.

A Team or Enterprise subscription combines two products that suit different jobs. Claude, available on the web, desktop and mobile apps, is the one for writing, research, analysis and collaboration across teams. Hannah's survey analysis and launch brief belong there.

Claude Code, a command line tool that gives access to Claude models in the terminal, is the one for terminal-based coding workflows and development tasks. Sam's implementation work belongs there. Every Team plan seat includes Claude Code, so the same subscription serves both of them.